After a `zoom` in the Claude API's browser use tool, an application should not interpret the next click's `x` and `y` as positions inside the zoomed image. They still refer to the full-viewport screenshot, as does the zoom's own `region`. Counting starts at the rendered page's top left corner, and neither a window frame nor a desktop is part of the space. This single frame, used for all coordinates in `browser_toolset_20260801`, is called viewport pixels.